Months after launch, the developer of a campsite-finder app notices that transcripts from old trip-planning jobs are still there, including jobs that paused at their spending limit. The team is also weighing a move to Google Cloud and wants to keep those limits.

Claude Managed Agents sessions are stateful resources, with or without a budget, and their transcripts persist until you delete them. Clearing out old jobs is a step the developer takes deliberately. Sessions are not eligible for ZDR (zero data retention), except for self-hosted Managed Agents under Legacy ZDR.

Session budgets, the hard spend ceilings set at session creation, are available in beta on three platforms: the Claude API, Claude Platform on AWS and Claude Models on Google Cloud (Anthropic managed). The planned move keeps the limits if it targets that Anthropic-managed Google Cloud offering.